**First steps for a cloud-hosted rental assistant**

A car-rental company runs its booking assistant on Claude Sonnet 5.5 through a cloud platform. The developer assigned to upgrade it was about to paste in a new model name and watch for failures, but a release freeze forbids code changes this week.

Two steps fit inside the freeze. Because the assistant runs on a cloud platform, the developer first checks that platform's model ID and setup for Claude Sonnet 5.6.

The second step is to have Claude list the breakage with this prompt:

```text
/claude-api list what breaks moving to claude-sonnet-5-6. Don’t edit code.
```

Claude checks what would break in the move and leaves the code untouched. The changes that can break Claude Sonnet 5.5 code include thinking that can't be disabled and rejected MCP server names. The Claude Sonnet 5.6 migration guide covers the updates to make afterward.